The Investment Summary on page 1 is what Task 5 of the initiating-coverage skill, in Anthropic's anthropics/financial-services repository, calls the most important page of the equity research report. Seven elements are required. They are an "INITIATING COVERAGE" header (not "Company Update"), a thesis-focused title, a rating box, research analyst information with credentials, a stock price performance chart as Figure 1, 3-4 detailed investment bullets and a financial summary table. The sample title given is "AI Platform Leader Positioned for 40% CAGR".